cosign 3 or later verifies a Claude Enterprise MCP tunnel release by checking the signature and provenance of the chart and both images. Replace each placeholder with its digest from the MCP tunnel releases page.

```bash
(
  set -- \
    --certificate-identity-regexp '^https://github\.com/anthropics/(mcp-gateway|tunnel)/\.github/workflows/publish\.yml@refs/heads/main$' \
    --certificate-oidc-issuer https://token.actions.githubusercontent.com
  for REF in \
    us-docker.pkg.dev/anthropic-public-registry/charts/tunnel@<chart-digest> \
    us-docker.pkg.dev/anthropic-public-registry/images/tunnel-gateway@<gateway-digest> \
    us-docker.pkg.dev/anthropic-public-registry/images/tunnel-client@<client-digest>
  do
    cosign verify "$@" "$REF" > /dev/null &&
      cosign verify-attestation --type slsaprovenance1 "$@" "$REF" > /dev/null &&
      echo "Verified $REF" || exit 1
  done
)
```

Three `Verified` lines mean you can deploy by these digests, copying the release to your private registry if you use one. With fewer, don't deploy the release.